An in-house litigation counsel is looking at a memo that was later forwarded to an outside consultant. He cannot tell whether that forwarding cost the company its protection, and he wonders what an automated first review would do with the entry.

Under the privilege-log-review skill in the claude-for-legal litigation-legal plugin, Claude is instructed to keep the privilege designation on and flag the entry whenever the call turns on a subjective test. The skill names four such tests: dominant purpose, reasonable contemplation, common-interest scope, and waiver by later sharing. His memo falls under the last one, so it stays designated as privileged and is marked ✅ + ⚠️ for the attorney. The skill's reasoning for leaning this way is that under-designation waives privilege, while over-designation is correctable.